**Where's the button to add Salesforce to Claude Tag?**

Open **Organization settings > Claude Tag > Claude's connectors**, click **Add**, and choose **Salesforce**. A connect form appears, asking for the Client ID, Client secret, Token URL, and Allowed websites, plus optional Scopes on the **Advanced** tab. Clicking **Connect** saves the connector.

Check two things before that click. The **Allowed websites** field shows an example host that can't resolve, so enter your org's host, such as `yourcompany.my.salesforce.com`. Also, the first credential added for a service from this tab is on in every workspace and channel as soon as it is saved, so sort out a narrower reach beforehand if you want one.